During one long chat, a farm irrigation assistant needs two different changes. First the grower reports water restrictions, so the assistant should suggest shorter cycles. Later a soil-moisture probe comes online that the assistant should be able to query.

Both changes can travel in a mid-conversation system message, a `{"role": "system"}` message appended to a Claude API conversation so that the cached prompt prefix keeps matching. It works only on supported models, and Claude Sonnet 5 is not one of them.

The two changes take different forms. The water-restriction rule is an instruction, so it is sent as the message's plain text. The probe is a new tool, so its definition goes in a `tool_addition` block, which also serves to change an existing tool's definition. That block needs the `inline-tools-2026-09-15` beta header and a platform that accepts it, and it can still cause a cache miss in some cases.